**Contact details in a law enforcement request to Anthropic**

The contact details in a law enforcement request identify who is handling the matter and how to reach them. Anthropic asks for three items: the name of the contact person handling the matter, such as a detective or investigator; that person's phone number; and the official law enforcement agency request email address. An agent authorized to gather evidence in connection with an official investigation should include all three when emailing Anthropic for records.